A genomics postdoc can't locate a large alignment file, nor the output of a run that was still going when her research app closed. Both came from jobs that the standalone Claude Science app sent to her cluster over SSH. Results of jobs still running when access ended, and files over about 100 MB that stayed on the cluster or server, have to be fetched by hand.

First she finds the scratch directory that the app used there. Common locations are `$SCRATCH`, `$WORK`, `/scratch/$USER`, `~/scratch` and `~/.claude-science-scratch`. Once the job finishes, she logs in to the cluster and lists the jobs, substituting her scratch directory's path:

```
ls -lt <scratch directory>/.claude-science/jobs/
```

Each job has its own folder, and the most recently changed one is listed first. She copies the files she needs from the job's folder.